`instanceof TextBlock`, `is_a?(Anthropic::Models::TextBlock)` and `block.text().ifPresent(...)` are the text-block tests in the Anthropic PHP, Ruby and Java SDK quickstarts. Each one is applied to the content blocks of a Claude response so that only text gets printed. PHP reads the blocks from `$message->content`, Ruby from `message.content`, and Java from the method `message.content()`.

```php
foreach ($message->content as $block) {
    if ($block instanceof TextBlock) {
        echo $block->text . PHP_EOL;
    }
}
```

```ruby
message.content.each do |block|
  puts block.text if block.is_a?(Anthropic::Models::TextBlock)
end
```

```java
for (var block : message.content()) {
    block.text().ifPresent(textBlock -> IO.println(textBlock.text()));
}
```